Numeric values for `access` on a memory store traded meanings in self-hosted Claude Managed Agents releases after 0.16.0. A client that keeps sending the number it used before now gets the other permission, and nothing signals the change, since no error is returned. Update such clients when you upgrade from 0.16.0 or earlier so that they send `read_only` or `read_write` in place of a number.